The filename attached to a Managed Agents session file was chosen by the agent or by whoever uploaded it, so it should not decide where a download lands on disk. In Java with the Anthropic SDK, make a folder named after the session under `session_files`, print `entry.filename()` next to the ID if you want to see it, and build the destination path from `entry.id()`. Here `entry` is one item of the session's file list.

```java
var outDir = Files.createDirectories(Path.of("session_files", session.id()));
var target = outDir.resolve(entry.id());

try (var download = client.files().download(entry.id())) {
    Files.copy(download.body(), target, StandardCopyOption.REPLACE_EXISTING);
}
System.out.println(entry.id() + " " + entry.filename());
```